"No administrator rights" is one of the conditions for a per-user OpenSSH client in Claude Desktop 4.4212.0 or later on Windows. A per-user client lives under the user's `AppData\Local` folder and is named in the `sshClientPath` setting, and it makes the SSH connection only if Claude Desktop runs without administrator rights. Claude Desktop has those rights when it is started as administrator, when it runs under the built-in Administrator account, and when an administrator uses it on a device with User Account Control turned off.